Automating complex review processes is the job of the compliance and claims agents demonstrated live in one claude.com webinar, while its software engineering (SWE) agents are shown accelerating development. These demonstrations present Claude Code and the Agent SDK powering real workflows, and they belong to the on-demand session "Claude Code for Financial Services."